# How to Report Preserved-Thinking Eval Results

Preserved thinking, available on Claude API models such as Claude Fable 5.2 and Claude Haiku 5.5, ties each `thinking` block to the conversation that produced it. A harness that edits history loses reasoning under `drop_block`, the setting that drops mismatched blocks instead of failing the request. The three-arm protocol measures a migration with Arm 1 (current harness), Arm 2 (current harness with `drop_block`) and Arm 3 (fixed harness with `drop_block`). These steps turn the runs into a report.

1. **Split by traffic class.** Results are compared per class of traffic. A product with, for example, short chats and long agent sessions reports each one on its own.
2. **Place the figures side by side.** For each class, show the three eval scores, the token usage and two drop counts. There are two counts because `drop_block` is set only in Arm 2 and Arm 3.
3. **Qualify the Arm 1 score.** It comes from the eval's earlier runs, and it counts as a clean baseline only when those runs saw no 400 errors from the preserved-thinking check.
4. **Keep model-check entries apart.** These concern switching models mid-conversation. Count them separately from `prefix_binding_mismatch` entries, which report a conversation mismatch, since Arm 3's goal of zero applies to the mismatch entries only.
5. **State what lost reasoning cost.** In Arm 2, each response's `input_transformations` is joined to the conversation's score and token usage. Use that join to say whether the conversations that lost reasoning had lower scores or higher token use, and give the size of the difference.